A cut-off answer from the Claude Messages API can mean that Claude's reasoning ran long enough to consume the whole token limit before the reply began. Reducing effort, which controls how much Claude thinks, is one remedy, and allowing more tokens is the other. The limit to raise is `max_tokens`, which C# and Go write as `MaxTokens`, Java as `.maxTokens()` and PHP as `maxTokens`.